# Briefing: What to Ask Before Debugging a Zoom Meeting SDK Problem

Anthropic's knowledge-work-plugins repository on GitHub contains a partner-built Zoom plugin for Claude, meant for planning, building and debugging Zoom integrations. Inside its meeting-sdk skill is a reference file titled "Forum-Derived Top Questions (Meeting SDK)". The file is a checklist of what developers ask again and again about the Zoom Meeting SDK on Web, Mobile, Desktop and Linux.

Its first instruction is to ask a short set of routing questions before anything else:

1. **Platform.** Is the app on Web, Android/iOS, Windows/macOS or Linux headless?
2. **Web integration.** On the web, is it Client View or Component View, the two ways of integrating the SDK there?
3. **Join type.** Does the user join as a participant or start the meeting as host?
4. **Auth inputs.** Which of these does the developer have: `sdkKey`, `sdkSecret`, `meetingNumber`, `role`, `zak`, `passcode`?
5. **Exact error.** What are the full error code or message and the SDK version?

Two of the auth inputs carry conditions. The `sdkSecret` stays on the server only, and `zak` applies when starting a meeting as host, which ties the fourth question to the third.

Raw data shows why the platform question matters. Its availability varies by platform, so the reference says to always ask for the platform and SDK variant, and whether the developer is using the raw-data APIs supported on that platform. When starting a raw recording fails on permissions, two things are checked: the required entitlements or features, and the app or OS permissions.